`wait` is not the only call that can follow a `status: "running"` tool result on the Claude Messages API. With async tools, Claude may call other tools instead of the wait tool if it has other work. The application treats those calls as ordinary ones and answers them as usual. When the slow tool eventually finishes, its result belongs in the next message that the application sends.